"Default workspace" is the name for the workspace that every Claude Platform organization has, where a workspace is a way of organizing API usage within the organization. Three operations are unavailable for it: renaming, archiving and deleting. Its membership also works differently from that of the workspaces you create. It keeps no member list, because each member's organization role decides their access to it.